**Tool runners in the Python, TypeScript and Go SDKs**

Tool runners are an SDK feature to consider when a Claude Managed Agents (beta) client moves to production in Python, TypeScript, or Go. Their advantage over a minimal hand-written loop on the session event stream is that they reconnect for you. Using them is optional: a client can instead implement reconnection in its own code.